**Q: Tweaked my Claude Sonnet 5 code-review prompt, ran it on one pull request, and the output looked nicer. Good enough to ship?**

One pull request doesn't validate a gain. Take a subset of your evals or test cases and iterate on the prompt against it, checking whether recall or F1 score improves. Recall is the share of real bugs that the review reports, and F1 combines recall with precision, the share of reported findings that are real. A tidy-looking review can hide a loss, because under conservative prompts Claude Sonnet 5 typically shows higher precision while measured recall can fall. Run the old and new prompts on the same subset and compare the scores before adopting the change.